REVIEW.md in anthropics/anthropic-sdk-java sets casing rules for new hand-written public names, parameters and options. In PascalCase and camelCase, an initialism is written like a word, and a product name that isn't an initialism keeps its capitals:

```
ApiKey
AwsClient
UserId
GitLab
```

A word in the wrong case is reported as Important. The exceptions are a name that overrides or implements an existing one and a name that is the same option on another client.